**Triage guide: which prompt cache findings on the Claude API deserve work first?**

After collecting cache diagnostics results from Claude Messages API traffic, sort them by pairing each `diagnostics` value (whether the request changed from the previous one) with `usage.cache_read_input_tokens` (whether the cache hit). The guide below covers turns that passed a real `previous_message_id`.

**Fix in your request code: a `*_changed` type with low or zero reads.** The request differs from its predecessor, and `type` points at the part responsible: `model_changed`, `system_changed`, `tools_changed` or `messages_changed`. Only the earliest divergence is reported, so another may appear once this one is fixed.

**Look at timing and prompt size: `null` with low or zero reads.** The requests match, so there is no divergence to repair. Either the cache entry expired before the turn arrived, or the prompt is under the minimum cacheable length.

**Schedule for later: a `*_changed` type with high reads.** This rarely happens. A change fell late in the prompt while an earlier `cache_control` breakpoint still produced a hit. It is worth fixing, though the impact is low.

**Close without action: `null` with high reads.** The cache hit.

**Set aside for manual checks: `unavailable`.** No comparison was produced, so the read count cannot be interpreted this way. One cause is the comparison horizon: in a very long conversation whose only change sits deep in the message list, the API might return `unavailable` in place of a precise location. Another is a change in a prompt-affecting parameter such as `tool_choice` or `thinking` while `model`, `system` and `tools` match.